**The `resource_metadata` pointer in `WWW-Authenticate`**

`resource_metadata` is a pointer that an MCP (Model Context Protocol) server can include in the `WWW-Authenticate` header of its `401` response to direct Claude to its discovery metadata. Without that pointer, Claude searches the standard `/.well-known/` paths on the MCP server's origin for two documents: protected resource metadata and authorization server metadata. If those paths answer `404` and nothing has pointed Claude elsewhere, Claude can't locate the authorization server for the connector.